Two programmers at a robotics lab both use Claude Code with their Claude Console accounts. In the lab's usage export, one has a key ID beside her name and the other has none, which looks like a tracking fault.

The Usage and Cost Analytics API (beta) is reporting correctly. Its `actor` field says who a request is attributed to, and a member signed in to Claude Code with a Claude Console account is the `actor` no matter which sign-in method was used.

Only `api_key_id` varies. When Claude Code creates an API key during sign-in, the field holds that key's ID, and the key itself lives in the Claude Code workspace. Following a sign-in without an API key, the field is `null`.

A per-person breakdown should therefore use `group_by[]=actor`. Grouping by `api_key_id` alone would put the second programmer's requests in a `null` row.